**Q: Okay, two goals this sprint. Our recipe assistant on the Claude API needs to get quicker, and our new hire wants to learn how this kind of tuning is done. Same resource for both?**

I'd point you at two different ones. For the recipe assistant itself, run the Claude API skill's command in Claude Code:

```
/claude-api latency-optimize
```

It works on your application, measuring where it waits for the Claude API and testing changes that cut the wait without lowering output quality.

Your new hire should follow the Claude Cookbook's latency optimization notebook at https://platform.claude.com/cookbook/latency-optimization-latency-optimization. It's a worked example built around a sample agent: it constructs a latency eval (a test of response time), applies one technique at a time, and checks that quality stays above a threshold.